**My Skills API responses look dated, yet nothing errors**

*Requests succeed, but the response shape differs from what a coworker's fresh script gets. The one difference I can spot is that I send `skills-2025-10-02`. Related?*

That header explains it. `skills-2025-10-02` is the old beta header of the Claude Skills API. The Skills API is out of beta and needs no beta header now. Sending the old value does not break a request, which is why you see no error, but the response comes back in the old beta shape. To match your coworker's script, stop sending the header and check any parsing code built around the beta shape. The Files API behaves the same way with its old header, `files-api-2025-04-14`.